After a successful refresh of a customer's OAuth tokens in Claude Platform Linked billing (beta), both old tokens are on their way out: the refresh token you submitted is superseded, and the previous access token quits working within a few minutes. Their replacements arrive in the response as `access_token` and `refresh_token`. To learn how long each one lasts, read the number of seconds in `expires_in` for the first and `refresh_token_expires_in` for the second.